The accessibility-review skill in Anthropic's Design plugin (knowledge-work-plugins repository) names eight common issues for its WCAG 2.1 AA audits. In the order given, they are insufficient color contrast, missing form labels, no keyboard access to interactive elements, missing alt text on meaningful images, focus traps in modals, missing ARIA landmarks, auto-playing media without controls, and time limits without extension options.